**One search system for conceptual queries and specific lookups**

Users of a RAG (retrieval-augmented generation) application built with the Claude API may ask broad conceptual questions as well as narrow ones about an exact term like an incident ID. The first kind calls for a method that grasps context and meaning, and the second calls for a method that does not overlook exact matches. Semantic search fills the first role and lexical search fills the second, and Claude Academy recommends combining them because the joined system is more robust.